Three Claude Code version numbers determine whether your sessions can message one another: v2.1.224 for macOS, Linux, and Linux in WSL 2; v2.1.234 for native Windows; and v2.1.248 for the five cloud providers, namely Microsoft Foundry, Amazon Bedrock, Claude Platform on AWS, and the Anthropic managed and Google managed Google Cloud offerings. Each number is a minimum for the feature called cross-session messaging. On those cloud providers, and whenever you authenticate with an API key, messages stay limited to sessions on one machine.